**Q: Python, FastMCP. How do I register a reusable prompt on my MCP server?**

Decorate a function with `@mcp.prompt`, passing a `name` and a `description`, and have the function return `list[base.Message]`. A prompt in MCP (Model Context Protocol) is a set of pre-written messages that clients can request and send to Claude. The skeleton for a prompt named `format` looks like this:

```python
from mcp.server.fastmcp import FastMCP
from mcp.server.fastmcp.prompts import base

@mcp.prompt(
    name="format",
    description="Rewrites the contents of a document in Markdown format",
)
def format_document(
    doc_id: str = Field(description="Id of the document to format"),
) -> list[base.Message]:
    # Return a list of messages
```

Here `mcp` is your server object. Replace the comment with code that builds and returns the messages, which your server hands to any client requesting the prompt.